**Just added the MCP connector to an app on Claude Haiku 5.5. I assume my append-only design still covers everything?**

Not by itself. Claude Haiku 5.5 has preserved thinking, which means requests that return thinking blocks get a prefix check on the `system`, `tools` and earlier messages before each block.

The append-only habits are still required: send assistant turns back exactly as received, build `system` and `tools` once per conversation, and place every update in a new final message that stays there. With the MCP connector there is a further requirement, which is to pin each MCP server's tool list. Only with the lists pinned, the habits followed, and nothing rewriting your requests in transit can you treat the app as needing no change.